# How to list the workspaces a service account belongs to

These steps call the Claude API's List Workspaces For Service Account endpoint with curl.

**1. Get the right credential.** The endpoint takes an OAuth access token that carries the `org:admin` scope. Two routes produce one: the command `ant auth login --scope org:admin`, or a workload identity federation rule. An Admin API key will not work here.

**2. Identify the service account.** Its ID goes into the URL as the `service_account_id` path parameter of `GET /v1/organizations/service_accounts/{service_account_id}/workspaces`.

**3. Send the request.** The documented example is:

```bash
curl https://api.anthropic.com/v1/organizations/service_accounts/$SERVICE_ACCOUNT_ID/workspaces \
    -H 'anthropic-version: 2026-10-21' \
    -H "Authorization: Bearer $ANTHROPIC_API_KEY"
```

Although the variable is called `$ANTHROPIC_API_KEY`, the value after `Bearer` has to be the `org:admin` OAuth access token from step 1. The `anthropic-version` header is optional.

**4. Choose a page size.** Without a `limit` query parameter, a page holds 20 results by default. Any value from 1 to 100 is allowed, so `?limit=100` requests the largest page.

**5. Fetch the remaining pages.** When the response contains a non-null `next_page` value, pass it back as the `page` query parameter. The cursor is opaque, so send the value that the previous response returned. In the command below, `$NEXT_PAGE` holds that value:

```bash
curl -G https://api.anthropic.com/v1/organizations/service_accounts/$SERVICE_ACCOUNT_ID/workspaces \
    --data-urlencode "limit=100" \
    --data-urlencode "page=$NEXT_PAGE" \
    -H 'anthropic-version: 2026-10-21' \
    -H "Authorization: Bearer $ANTHROPIC_API_KEY"
```

Repeat step 5 until `next_page` comes back null.